**None of our policies mention `managedSourcesBehavior`, yet telemetry shows `first-wins`. Where is that coming from?**

That is the reported value when nobody sets the key. The `managed_settings.source_behavior` attribute of Claude Code's `claude_code.managed_settings_resolved` event holds the `managedSourcesBehavior` value Claude Code read, and it has two possible values: `"first-wins"` and `"merge"`. If no managed source sets the key, the attribute shows `"first-wins"`.

So a `"first-wins"` reading can mean either that a source chose it explicitly or that the key was left unset. Under `first-wins`, the companion `managed_settings.sources` array may include sources whose keys don't take effect. The event requires Claude Code v2.1.274 or later.